An engineering manager is uneasy about letting Claude edit its own instructions. She wants to see what prompted each change and be sure a human signs off.

Claude Tag handles skill updates as ordinary pull requests. When Claude proposes an update, it opens a pull request against the skills repository, the GitHub repository holding the instructions that teach it tools and processes. The pull request comes from the Claude GitHub App identity and links back to the thread that prompted it, so she can trace the reason. It is hers to approve, edit or close like any contributor's, and a person merges it. To require a person's approval before a change reaches the default branch, admins can require a second approval on Claude's pull requests.